Before a launch, an engineering manager asks what happens to everyone else if one runaway agent grabs every connection slot in the network proxy in front of it. The team uses srt-proxy, which runs the HTTP proxy of Anthropic's Sandbox Runtime on its own while a host runs the workload elsewhere, such as in a VM or a container. The proxy serves a single sandboxed client. A client that exhausts its slots, for example by opening all 256 TLS-terminated tunnels allowed at once, therefore denies service only to itself. There is no second client behind the same proxy to be shut out by it.